The `disabled` type of the `workflows` member is the off switch for dynamic workflows in Claude Managed Agents (beta), the feature that lets an agent write a workflow and start runs across many threads. It is sent in an `agents.update()`:

```json
{
  "multiagent": {
    "type": "multiagent_20261001",
    "workflows": {"type": "disabled"}
  }
}
```

The setting holds until a later update turns workflows on again. Sending `workflows: null` is no substitute, since `null` puts a member back to its default and `workflows` defaults to enabled.